**Answering project questions from memory in Cowork Memory**

A question like "why did we choose X" asks about something in a project's past. The Cowork Memory plugin handles it, along with "what do we know about Z" and "what's our approach to Y", through a skill that draws on the memory a project has accumulated. That memory serves as the knowledge base for the answer. The skill that does this work is `knowledge-agent`.